A publishing house has a housekeeping service for its Claude Enterprise account. One worker scans projects and files to find abandoned drafts, and a second worker removes the ones an editor approves. The developer planned a single credential shared by both.

For a Compliance API workflow that both reads and deletes, use two Compliance Access Keys with separate scopes. An owner creates them on the API settings page in claude.ai:

- a read key with `read:compliance_user_data`, for the scanner
- a delete key with `delete:compliance_user_data`, for the removal worker

The split limits damage from a leak. If the scanner's key escapes, whoever holds it can read but cannot delete data. A combined key in the same leak could permanently remove chats, files, projects and code artifacts. Both secrets belong in a secrets manager.